**Calculated data traceability in the instrument-data-to-allotrope skill**

Calculated data traceability is the practice of linking each computed value in Allotrope Simple Model (ASM) output back to its source data, using `data-source-aggregate-document`. The field classification guide of the instrument-data-to-allotrope skill, in the Bio-Research plugin, gives three reasons for it. For audits, the link proves that a value came from specific raw data. For debugging, it traces unexpected results back to where they originated. For reprocessing, it shows which inputs to re-analyze if algorithms change.